The Code Modernization Playbook from Anthropic describes a compliance problem with legacy systems. Compliance requirements continue to evolve, it says, while legacy systems remain static. The result is "an ever-widening gap between what regulations demand and what systems can deliver." The guide raises the point alongside unpatched security vulnerabilities in its discussion of rising technical debt and security risks.